# How to change a service account's description with curl

These steps edit the description of a service account, a named non-human identity in an organization, through the Claude API.

**1. Obtain the right credential.** The Update Service Account endpoint requires an OAuth access token with the `org:admin` scope. One way to get it is this command:

```bash
ant auth login --scope org:admin
```

A workload identity federation rule is the other way. Admin API keys are not accepted.

**2. Find the account ID.** The endpoint is `POST /v1/organizations/service_accounts/{service_account_id}`, and the final path segment is the string ID of the account to update.

**3. Start from the basic request.**

```bash
curl https://api.anthropic.com/v1/organizations/service_accounts/$SERVICE_ACCOUNT_ID \
    -H 'Content-Type: application/json' \
    -H 'anthropic-version: 2026-10-21' \
    -H "Authorization: Bearer $ANTHROPIC_API_KEY" \
    -d '{}'
```

The variable is called `$ANTHROPIC_API_KEY`, but the Bearer value has to be the `org:admin` OAuth token from step 1. The `anthropic-version` header is optional.

**4. Put the new text in the body.** Replace `-d '{}'` with a body such as this:

```bash
-d '{"description": "Deploys the main branch"}'
```

The `description` parameter is optional, takes a string or null, and has a maximum length of 2000. A string replaces the current description. Leaving the parameter out keeps the current text, and `null` clears it, after which the field is stored as an empty string.

**5. Leave the role out of a description edit.** Setting `organization_role` to `admin` may need an interactive credential, meaning a user OAuth token or a Console session. That applies even when the account is already `admin` and the value would not change.